**Following one request out of the sandbox: secret substitution in Claude Managed Agents**

Suppose an agent in Claude Managed Agents (beta) calls Notion with a key read from `NOTION_API_KEY`. The key lives in a vault, which is one end user's collection of credentials. It was stored with the Python SDK:

```python
env_credential = client.beta.vaults.credentials.create(
    vault_id=vault.id,
    display_name="Notion API key for sandbox",
    auth={
        "type": "environment_variable",
        "secret_name": "NOTION_API_KEY",
        "secret_value": "ntn_your-secret-here",
        "networking": {
            "type": "limited",
            "allowed_hosts": ["api.notion.com"],
        },
    },
)
```

**Inside the sandbox.** The credential is keyed by `secret_name`, the variable's name. The sandbox holds only an opaque placeholder, so the agent never sees the real key.

**At egress.** As the request leaves, the placeholder is swapped for the actual secret. This works for clients that send the secret value verbatim in the outbound request.

**The credential's host list.** `allowed_hosts` names the hosts for which substitution can happen, here only `api.notion.com`. A `"limited"` list is strongly recommended, since it prevents the key from reaching unauthorized hosts. The alternative, `"type": "unrestricted"`, serves callers whose domains cannot be enumerated in advance.

**The environment's permission.** The credential's list decides which requests carry the secret. It does not decide which requests may be made. The agent reaches `api.notion.com` only if the environment level allows it too. Both levels must include the domain, by listing it in `allowed_hosts` or through `unrestricted` networking.

**Self-hosted sandboxes.** `environment_variable` credentials are not yet supported there. Running your own proxy that replaces placeholders with real secrets at egress gives the same behavior.